**Template: the summary paragraph for a Claude cost migration**

Use this outline to write up an eval-driven search for a cheaper Claude model and effort setting. Each slot is filled with figures from a measured migration on a frontier-hard eval; substitute your own measurements.

**Slot 1: the saving, from fresh-run means.** "The selected configuration cost 46% less than the same model's high effort setting and 43% less than the old-model baseline." The single cheapest pass during selection read -50% and -48% on those two comparisons. It stays out of the summary because it is the favorable end of a spread.

**Slot 2: the billing basis.** "Both arms were costed from the eval harness's token ledger. Re-priced the way the Claude API bills cached tokens, using exact token counts from the cache breakpoints, the baseline reduction is about 40%." The two figures describe the same runs. Either is a like-for-like comparison, since both arms share one basis in each calculation.

**Slot 3: the confirm result.** The confirm is a pre-registered set of fresh runs of the chosen configuration. "Selected at 11 of 20, the identical configuration scored 11, 6 and 11 across three fresh runs and failed the stability clause." Report this even when selection looked clean, and take the headline from the confirm's number instead of the selection round's.

**Slot 4: the verdict, in three parts.** State cost, mean quality and variance separately. For this migration the cost cut was firm, mean quality was comparable within noise, and results were noisier than baseline. Dropping the third part would hide the 6.